**Claude Cowork: global instructions**

Global instructions in Claude Cowork are standing instructions that apply to every Claude Cowork session. They are useful for a preferred tone, an output format, or background on the user's role and team. To set them, go to Settings > Claude Cowork in the Claude desktop app, click "Edit" next to Global instructions, type the instructions, and save.